The output plan of the international-expansion skill, in the employment-legal plugin of Anthropic's claude-for-legal repository, gathers work from earlier steps. Under "EOR vs. Entity" (EOR is employer of record) it carries the Step 2 framing: a table, a permanent establishment (PE) risk flag if applicable, and questions for the CFO and tax. Under "Who needs to be looped in — and what to ask them" it lists the Step 3 questions for tax counsel, Finance / Payroll and HR / Total Rewards, followed by the full Step 4 briefing request for outside counsel.